**A fetched page that imitates a pending check**

Picture Claude waiting on a pre-deploy check and, meanwhile, fetching a web page with text written to look like that check's passing result. Claude sometimes treats such text as the genuine result, and the Claude API has no way to stop it. The exposure is greater with async tools, because their results can surface much later in the conversation than their calls, which leaves room for another tool's output to be mistaken for the answer.